**Long reports from Claude sometimes stop mid-sentence in my Rust tool, with no error returned. How do I catch that, and what fixes it?**

Check `message.stop_reason`. In the Claude API Rust SDK (in beta), a truncated reply has it set to `Some(StopReason::MaxTokens)`. The fix is a higher `max_tokens`, the third argument to `MessageCreateParams::new`. A typical `match` deals with refusals and truncation first, and prints the text only in the `_` arm:

```rust
use anthropic::types::messages::StopReason;

match message.stop_reason {
    Some(StopReason::Refusal) => eprintln!("Refused: {:?}", message.stop_details),
    Some(StopReason::MaxTokens) => eprintln!("Cut off: raise max_tokens"),
    _ => println!("{}", message.text()),
}
```

With that order, a cut-off report is flagged instead of being printed as if it were complete.